Data analysts at a research firm use Claude Desktop with remote servers and often open HTML reports generated there. Their administrator wants those files shown without running scripts, but blocking all outside websites would annoy people who look things up in the Browser pane.

The managed setting `disableRemotePreviewScripts` is the narrower control. It turns off scripts in HTML files that users open in Desktop's SSH and WSL sessions, and it leaves external browsing on.

```json
{
  "disableRemotePreviewScripts": true
}
```

The value must be the JSON boolean `true`; the string `"true"` is ignored. Placing it on the servers won't work, because Desktop doesn't read this key from the remote machine or the WSL distribution. It requires Claude Desktop v5.1231.0 or later for the Browser pane and v7.37095.0 or later for the file pane.